**Code review: `effort` placement in a Claude Opus 5 request (Python SDK)**

The change under review adds a trip-planning call that uses adaptive thinking, the mode in which Claude Opus 5 reasons before answering, together with a weather tool.

*Comment 1, needs a fix.* The draft passed `effort` as a sibling of the `thinking` argument. On Claude Opus 5, `effort` controls how much the model thinks, and its place is inside `output_config`. The corrected request is:

```python
import anthropic

client = anthropic.Anthropic()

weather_tool = {
    "name": "get_weather",
    "description": "Get the current weather for a city.",
    "input_schema": {
        "type": "object",
        "properties": {
            "city": {"type": "string", "description": "City name"}
        },
        "required": ["city"],
    },
}

response = client.messages.create(
    model="claude-opus-5",
    max_tokens=16000,
    thinking={"type": "adaptive", "display": "summarized"},
    output_config={"effort": "high"},
    tools=[weather_tool],
    messages=[
        {
            "role": "user",
            "content": "Plan a road trip out of San Francisco with two stops, "
                       "weighing weather and drive time.",
        }
    ],
)
```

*Comment 2, optional.* The value `"high"` matches the default on Claude Opus 5. The full set of levels is `low`, `medium`, `high`, `xhigh` and `max`, where `xhigh` stands for extra high. An inline comment that lists all five would help the next person who tunes this call.

*Comment 3, approved as written.* The rest of the request has the right shape. The client comes from `anthropic.Anthropic()`, the call is `client.messages.create` with `max_tokens=16000`, and `weather_tool` supplies `name`, `description` and `input_schema` before it is passed in the `tools` list.